**Q: I don't care about the old encoding. I just want Claude Code to edit this file normally after "File is not valid UTF-8". Can I tell it to overwrite the whole thing?**

You have two routes. To keep the content and go on using the Edit tool, convert the file to UTF-8. If it was supposed to be UTF-8 all along, fix the invalid bytes. Then ask Claude to make the edit again.

Overwriting in place won't work on Claude Code v2.1.299 or later, since the Write tool refuses such a file too. To replace everything with new UTF-8 text, the file has to be deleted first, and then Claude can create it with Write.